**I'm new to all this and I work with our legal team. People here give Claude tasks in Slack these days. Would that work have to be reviewed separately from their chats, or can it all go together?**

It can go together. Since the Compliance API returns transcripts of Claude Tag sessions started in Slack, what people hand to Claude in Slack can be part of the same compliance review as their chats and their Cowork sessions. Anthropic lists Security and Legal as the departments the feature is for, so a legal team is one of its intended audiences. As announced on November 3, 2026, the feature is in beta and is for Claude Enterprise organizations.